# Porting guide: Claude Managed Agents event fields across SDK languages

An event handler for Claude Managed Agents (beta) needs its field names adjusted when it moves between SDK languages.

| Field | Java | PHP | C# and Go |
| --- | --- | --- | --- |
| `evaluated_permission` | `evaluatedPermission` | `evaluatedPermission` | `EvaluatedPermission` |
| `stop_reason` | `stopReason` | `stopReason` | `StopReason` |
| `retry_status` | `retryStatus` | `retryStatus` | `RetryStatus` |
| `workflow_run_id` | `workflowRunId` | `workflowRunID` | `WorkflowRunID` |

`evaluated_permission` is on `agent.tool_use`, the call event for prebuilt tools such as bash and file operations, and on `agent.mcp_tool_use`, the call event for MCP server tools. These two events usually include `evaluation` too, which C# and Go name `Evaluation`. Together the fields show how a call was evaluated.

`stop_reason` is included in `session.status_idle` and `session.thread_status_idle`, the events that show a session or thread waiting for input.

`retry_status` belongs to the typed `error` object of `session.error`, which reports an error during processing. In C# and Go that object is `Error`.

`workflow_run_id` comes with `session.thread_created`, the event for a newly created multiagent thread. A thread of a workflow run gets the run's ID. Any other thread gets `null`, and languages represent that value differently: Python uses `None`, Ruby uses `nil`, Java uses `Optional.empty()`, and Go uses the empty string. A Python test against `None` therefore becomes a string comparison in Go:

```go
func belongsToWorkflowRun(workflowRunID string) bool {
	return workflowRunID != ""
}
```

The Java and PHP spellings of this field differ only in the last letter, `workflowRunId` against `workflowRunID`.